# How to move an MCP tunnel proxy from Compose to Helm

The proxy for MCP tunnels on Claude Platform (research preview) uses the same configuration fields under both deployment methods. What changes is where the configuration comes from. Under Compose, the proxy reads `/etc/mcp-gateway/config.yaml`. Under Helm, it reads a rendered ConfigMap, which is populated from the `gateway.config.*` values.

**Step 1: Account for the required fields.** Four settings have no default under either method: `listen_addr`, `tls.cert_file`, `tls.key_file` and `routes`. Confirm that the rendered ConfigMap contains all four.

**Step 2: Check the style of your route keys.** If `routes` uses bare subdomains such as `wiki`, then `tunnel_domain` must hold the base domain assigned to the tunnel. The proxy tries an exact hostname match first, and then removes that suffix and matches what remains. An empty `tunnel_domain` leaves only exact full hostnames working as keys.

**Step 3: Recheck the upstream addresses.** Upstream MCP servers may sit at new addresses after the move. By default the proxy may connect only to the RFC1918 private ranges. The `upstream.allowed_ips` field sets the permitted IPv4 CIDR ranges or single addresses. Setting `upstream.disable_ip_validation: true` turns the validation off entirely, and it is mutually exclusive with `allowed_ips`.

**Step 4: Carry over operational overrides.** Any value that you changed in the Compose file and do not copy falls back to its default. Logging returns to `info` unless `log_level` is `debug`, `warn` or `error`. The wait for in-flight requests during graceful shutdown returns to `30s` unless `shutdown_timeout` says otherwise.